A 3D-printing bureau's agent slices models and queues print checks through async tools, and a technician confirms some calls by hand. Near the spending limit, the developer sees the job wait for approval, turn active, then stop without the agent saying anything.

That sequence is normal for a Claude Managed Agents (beta) session that has both a budget and async tools. Besides checking the cap before each model request, the platform checks it before each tool call, and new calls don't run once it is reached. Open work can keep adding to list cost (spend at public list rates) until it ends, including a call that the technician allows at the cap.

An idle event with `requires_action` can arrive before `budget_reached`. After the confirmation or tool result, the session can go `running` with no model request, then idle with `budget_reached`. The interface shouldn't read that `running` as resumed agent work.